An empty tag map on a project returned by the Claude Compliance API is not proof that the project is untagged. The map also comes back empty when tags aren't served for that project. Where entries are present, each one pairs the text of a tag key with the text of its value. This map appears in the project details under the field name `tags`.